# Worked example: from `navigate` to an element reference

Suppose a user asks `claude-opus-5-6`, equipped with the browser use tool, to open example.com/docs and explain how to get started. In this example Claude replies with two calls to member tools of the browser toolset: `navigate` with the URL, and `read_page` with `{"filter": "interactive"}`.

Anthropic executes neither call. Your executor, the piece of your application that drives the browser and produces tool results, runs `navigate` and then `read_page`. Your next request carries a `user` message holding one `tool_result` per call. Each result matches its call through `tool_use_id` and repeats `"toolset_name": "browser"`.

```json
{
  "role": "user",
  "content": [
    {
      "type": "tool_result",
      "tool_use_id": "toolu_01NRLabsLyVHZPKxbKvkfSMn",
      "toolset_name": "browser",
      "content": [
        { "type": "text", "text": "Navigated to https://example.com/docs" },
        {
          "type": "browser_state",
          "tabs": [
            {
              "tab_id": "tab-1",
              "title": "Documentation",
              "url": "https://example.com/docs",
              "active": true
            }
          ]
        }
      ]
    },
    {
      "type": "tool_result",
      "tool_use_id": "toolu_01UvHU5cDyTZ2vXKf5wCkPqR",
      "toolset_name": "browser",
      "content": [
        {
          "type": "text",
          "text": "link \"Documentation\" [ref_1]\nlink \"Getting started\" [ref_2]\ntextbox \"Search docs\" [ref_3]"
        }
      ]
    }
  ]
}
```

The two results have different shapes. For `navigate`, a short text block sits beside a `browser_state` block describing the tab that loaded, with its `tab_id`, `title`, `url`, and `active` flag. For `read_page`, the content is text, and every element listed in it ends with a reference in brackets.

Those references are what Claude acts on next. To reach the getting-started page, it can click `ref_2` on its following turn. It has no need to find the link in a screenshot beforehand.